**Loading Claude Code instructions only for certain files**

Project instructions can be divided by topic, and some topics matter only for particular files. Claude Code handles this by loading an instruction file on demand for matching files when its frontmatter includes `paths:`. Leave `paths:` out and the file is loaded as the session begins. These topic files are called rules, they are unenforced guidance, and they live in the project's `.claude/rules/` directory.